At a grocery chain, a data team lead has four requests labeled "agent": forecast demand, optimize delivery routes, apply a fixed discount rule, and tag each complaint by topic. Before scoping any agent, Anthropic's forward deployed engineering (FDE) team asks whether another solution would handle the work better. Its guidance in "How Anthropic's engineers turn ideas into AI agents" (December 7, 2026) suggests starting with an existing Claude product if one already covers the task. It also notes that a different tool may fit better. A machine learning (ML) model is often better for prediction, an OR solver for optimization, plain code for fully deterministic workflows, and a single API call for a one-pass classification or summarization task. By that guidance, each of the lead's four requests has a likely alternative to check first.